**Q: Some of our groups come from our identity provider and some were made by hand. Am I right that Anthropic's Terraform groups data source tells me which is which?**

That's right. Each item returned by the `anthropic_beta_rbac_groups` data source in the Anthropic Terraform provider, currently in public beta, has a read-only String attribute called `source_type` that says how the RBAC (role-based access control) Group was created. It has two available values. `"direct"` marks groups created directly, for example in the organization's admin settings. `"scim"` marks groups provisioned by the identity provider. Your hand-made groups should show `"direct"`, and the ones your identity provider provisioned should show `"scim"`.